**Q: My notes say Claude Code has no native Windows support, and that shift+tab doesn't switch modes there. Still right?**

Both notes were overtaken in July 2025. Claude Code 1.0.51 (July 11, 2025) added support for native Windows, with one requirement: Git for Windows.

Mode switching on Windows then changed twice. Version 1.0.54 (July 19, 2025) made alt + m the mode-switching shortcut, and plan mode rendered properly from that release. Version 1.0.56 (July 23, 2025) enabled shift+tab for mode switching on Windows, but only on versions of Node.js that support terminal VT mode. If shift+tab did nothing on a Windows machine running 1.0.56, VT mode support in the installed Node.js version was the condition to check.